# How to Correct and Maintain an ai-governance-legal Practice Profile

The ai-governance-legal plugin from the `anthropics/claude-for-legal` repository keeps a team's AI governance positions in a practice profile, a plain text configuration file written by the cold-start interview:

```
~/.claude/plugins/config/claude-for-legal/ai-governance-legal/CLAUDE.md
```

**1. Check the registry at the end of setup.** When the interview shows its closing summary, examine the use case registry most carefully. Confirm that your red lines, the uses that are automatic nos, were recorded correctly, because the triage skill is driven by them.

**2. Treat odd output as a signal.** According to the cold-start-interview skill, an output that feels off usually means a position needs tuning, and the output will tell you which one.

**3. Pick a way to make the change.** A quick fix can be made by editing the file directly. You can also say "update my playbook to prefer X" or "change my escalation threshold to Y", and the relevant skill writes the change. For larger revisions, use a command:

```
/ai-governance-legal:cold-start-interview --redo
/ai-governance-legal:cold-start-interview --check-integrations
/cold-start-interview --redo <section>
```

The first repeats the whole interview, the second re-checks what is connected, and the third re-interviews a single part.

**4. Know where changes cluster.** After first setup, the most frequently adjusted sections are the use case registry and red lines, the vendor AI review red lines, and the regulatory regimes in scope.

**5. Watch for drift.** Run `/ai-governance-legal:policy-monitor` to sweep saved AI impact assessments, triage results and vendor reviews. It looks for places where the written AI governance policy has stopped matching practice, and it proposes updates.

The skill describes the profile as improving with use: ten minutes of setup yields a working profile, and a month of use yields one "that reads like you wrote it yourself."